A service designer walks through a sample support system and notices that it changes addresses and creates returns without ever pausing to confirm. She wants to know how the reworked version deals with this, and how automated tests cope if confirmation is required.

In the support-desk example of anthropics/single-agent-loop-kit, built around the made-up Tamberwick Home, the answer key lists this as something an audit should notice: nothing in the starting `app/` system asks before a write. The `single_loop/` version, the same agent as a single loop, puts every write through one write gate. That includes writes made by the claims specialist.

The eval allows all of those writes, because it has no customer to ask.